At season's end, a youth soccer league wants a recap of how its coaching agent's notes on team tactics evolved over six months. The developer plans to pull all the earlier drafts in one go after the final match.

That plan is risky. Claude Managed Agents memory stores (beta) record each change as an immutable memory version, and past versions might be deleted after 30 days. To preserve history for longer, export versions through the API while they're still retained, for example on a weekly job. In Python:

```python
versions = client.beta.memory_stores.memory_versions.list(
    store.id,
    memory_id=mem.id,
)
for v in versions:
    full = client.beta.memory_stores.memory_versions.retrieve(
        v.id,
        memory_store_id=store.id,
    )
    print(full.content)
```

Retrieving a version adds the full `content` body to the fields from the list response. The job writes that text to the league's own storage in place of printing it.